A `fallback` block in a Claude API assistant turn determines what the client sends back. From the first time the turn is returned, the client should leave out the `thinking`, `redacted_thinking`, client-side `tool_use` and unpaired `server_tool_use` blocks that come before the final `fallback` block. The `fallback` block itself stays where it appeared. Omitting these blocks does not break the preserved-thinking check, which verifies thinking replayed in the history.